**Briefing: platform clients in anthropic-sdk-typescript**

*Scope.* The anthropics/anthropic-sdk-typescript repository contains the official TypeScript SDK for the Claude API together with its platform clients, which sit in `packages/{aws,bedrock,foundry,google-cloud,vertex}-sdk` and are released as separate packages. The rules below come from the repository's CLAUDE.md contributor file, which lists them among the rules the Claude SDKs share.

*Translation.* A platform client adapts a request to its platform's protocol, for example by moving `model` into the URL and placing `anthropic_version` and `anthropic_beta` in the body. CLAUDE.md classes this work as mapping, not as rewriting the request.

*Credentials.* First-party credentials stay away from the platform. A platform client never sends `ANTHROPIC_API_KEY`, `ANTHROPIC_AUTH_TOKEN` or a profile to the platform's host.

*Coverage gaps.* Some platforms do not serve every resource. Such a resource is either left off the client's type or made to fail with an error that says the platform does not serve it.

*Duplication.* Each platform client resolves credentials and translates requests itself. CLAUDE.md therefore describes the clients as copies of one another, in the same way that the SDK's stable and beta code are parallel copies.

*Examples.* Example code in the SDK uses a current model ID or the generated constant for one. Bedrock examples have an extra requirement: they use an inference-profile model ID, meaning one with a `global.` prefix or a regional prefix such as `us.`.